**Q: Quick one: to time a different Claude API setting, do I just overwrite the value in my app's config and change it back later?**

Better not to. A setting that is only being measured belongs in a test runner or behind a flag. That's the rule `/claude-api latency-optimize`, the claude-api skill's latency workflow, applies to its own experiments.

The arrangement suits how timing has to be done anyway. The current setup and the change must be timed side by side within one run, on the same tasks and from the same client, and a runner or flag keeps both available. The setting isn't a win until the measurement shows a shorter wait and your project's eval shows that quality held.